Consistent translation, theme tagging, and a suggested grade for feedback staff in any country, without each building the setup themselves, was the aim of a shared Claude Project holding grading guidance and standard prompts. Prosper Global calls those staff members "focal points." A planned link to Zendesk, the system that manages CARM feedback, was to follow. At the time of the Claude case study, though, Prosper Global's Community Accountability Reporting Mechanism (CARM) was only piloting Claude and verifying its results case by case before trusting it with live work.